`set-agent-actions` is a skill included in AI Agents for GoHighLevel, a MakeBox plugin for Claude. It gives a GoHighLevel AI agent an action, such as booking appointments, handing over to a person, transferring a call, starting a workflow, sending a text or automatic follow-ups. The skill can also change an action that the agent already has.